Rosa runs finance for a small manufacturer. She sends her first request for a revenue-versus-economy chart and expects a file to appear, but Claude replies with questions instead. She wonders whether her prompt failed.

This is expected behavior in Claude Cowork. After the initial prompt, Claude may ask questions, such as what to focus on or how to structure the output. Rosa's answers help it produce a more finished result, so she tells it which comparison matters most to her board and how she wants the summary organized. Claude then lists its steps and marks each one done as it works. From that list she can see what it has completed, for example extracting revenue from her board decks or pulling economic data from FRED, and what remains before the chart is saved.